Marta administers Azure for a small architecture firm. She is writing a shared environment file so that three developers can use the Claude Code CLI through Microsoft Foundry, and she wonders whether the resource name in it is only a label that she can shorten.

It is more than a label. Claude Code constructs the Microsoft Foundry endpoint URL from the value of the environment variable `ANTHROPIC_FOUNDRY_RESOURCE`. An incorrect name therefore produces a URL for a host that doesn't exist. The symptom is repeated connection errors on the first prompt, when Claude Code connects to the Azure resource.

Marta should use the exact name she noted when she created the resource in the Microsoft Foundry portal, with no placeholder text left in. A developer can confirm the value by running `/status` in Claude Code, which displays the resource name or base URL that was configured.